Forty volunteers have signed the permission form for a study, and the team now wants to reword a paragraph of it. A site coordinator asks whether the edit needs sign-off and whether those forty people must sign again. The study's protocol was first drafted with the clinical-trial-protocol skill for Claude Code in Anthropic's anthropics/healthcare repository.

Both of the skill's templates for the Statement of Compliance cover this case in nearly the same words. All changes to the consent form will be approved by the Institutional Review Board (IRB), so the reworded paragraph goes to the IRB. For people who consented using a previously approved form, the templates say "a determination will be made regarding whether a new consent needs to be obtained". The wording neither makes new consent automatic nor rules it out; it requires that the question be decided. The skill's README notes that professional consultation is required for clinical trial protocols.